One engineer on a museum audio-guide project lives in her shell, while her colleague prefers a browser window. Both need to supervise agents that write exhibit narration on Claude Managed Agents, and they wonder whether one of them will have fewer controls.

The `ant` CLI (version 1.32.0 or later) covers both habits with `ant beta:sessions connect`, which attaches to an existing session in one of two modes:

```bash
# Terminal view (default)
ant beta:sessions connect sesn_011CZkZAtmR3yMPDzynEDxu7

# Browser view
ant beta:sessions connect sesn_011CZkZAtmR3yMPDzynEDxu7 --web
```

The default terminal view needs an interactive terminal. Adding `--web` opens the Claude Console's session viewer in a browser instead. Sending messages, interrupting the agent, and allowing or denying tool calls are possible in either mode. One difference matters for multiagent sessions: the browser viewer follows every thread, and the terminal view follows the primary thread.